Dynamic filtering in Claude's web search tool is offered on four platforms: the Claude API, Claude Platform on AWS, Claude Models on Google Cloud (Anthropic managed), and Microsoft Foundry deployments hosted on Anthropic. The feature has Claude write and run code that trims search results before they enter the context window. It needs tool version `web_search_20260209` or later, and a Claude 4.6 or later model or Claude Mythos Preview.